Settings tuned for an older Opus model should not be carried over to Claude Opus 5.5 untested; trying several levels on your own tasks is the recommended approach. Defaults differ as well: `high` on Claude Opus 5 and its predecessors, `medium` on Claude Opus 5.5, where it is also the suggested start. Any of the five levels works, but `xhigh` and `max` need a generous `max_tokens` (`maxTokens` in Java and PHP, `MaxTokens` in C# and Go), which strictly limits thinking and reply together. The setting being tuned is effort, or `output_config.effort` in the Messages API.